# Questions and Answers: Scripts and Reports in Claude Code Plugin Commands

These answers draw on `plugin-features-reference.md`, part of the plugin-dev plugin's command-development skill in anthropics/claude-plugins-official. In its examples, `` !`...` `` executes bash, `$1` is the first argument, `@` references a file, and `${CLAUDE_PLUGIN_ROOT}` resolves to the plugin directory's absolute path.

**How does a command verify what a build produced?**
The output validation pattern builds first and inspects afterward, then reports build status and any validation failures.

```markdown
Build: !`bash ${CLAUDE_PLUGIN_ROOT}/scripts/build.sh`

Validate output:
- Exit code: !`echo $?`
- Output exists: !`test -d dist && echo "✓" || echo "✗"`
- File count: !`find dist -type f | wc -l`
```

**What if a plugin script fails?**
The graceful error handling pattern runs `` !`node ${CLAUDE_PLUGIN_ROOT}/scripts/process.js $1 2>&1 || echo "ERROR: $?"` `` and gives instructions for both outcomes. A successful run leads to reported results and suggested next steps, while a failed one leads to likely causes, troubleshooting steps and alternative approaches.

**Can script output be combined with other components' work?**
Yes. The reference's code review example takes a file as `@$1` and merges four parts into a final report. Static analysis comes from `` !`node ${CLAUDE_PLUGIN_ROOT}/scripts/lint.js $1` ``, deep review from the plugin's code-reviewer agent, a best-practices check from its code-standards skill, and documentation from the template `@${CLAUDE_PLUGIN_ROOT}/templates/review-report.md`.

**What general rules cover these commands?**
The reference's best practices summary has eight. Plugin commands should use `${CLAUDE_PLUGIN_ROOT}` for all plugin-internal paths, validate inputs early, document plugin structure and integrate with plugin components. They should also provide helpful error messages, handle edge cases, stay focused and be tested across installations.